At a small developer-tools startup, Mei runs partnerships and wants to find companies that might integrate with her product, based partly on the technology they use. Before adding a research plugin to Claude, she checks whether it has tools for looking up companies and technologies.

The Sumble plugin, listed in the Claude marketplace, provides four tools in this area:

- FindOrganizations
- EnrichOrganization
- MatchOrganizations
- SearchTechnologies

Three of them work on organizations and one on technologies. They sit alongside Sumble's stated purpose of researching any company directly from Claude, including seeing what technologies an organization uses. For Mei, SearchTechnologies and FindOrganizations are the names closest to her goal of locating companies by their technology, while EnrichOrganization and MatchOrganizations are the other organization tools available to her in the same plugin.